Contractors maintaining a warehouse inventory agent were supposed to be unable to add or remove stored logins. The owner's AWS IAM policy on Claude Platform on AWS denied `aws-external-anthropic:Create*`, `Delete*` and `Archive*`, yet a contractor added a new credential without trouble.

A vault is the container, and each credential inside it is governed by `UpdateVault`, which none of those wildcards match. These routes all map to it:

```text
POST   /v1/vaults/{id}/credentials
POST   /v1/vaults/{id}/credentials/{id}
POST   /v1/vaults/{id}/credentials/{id}/archive
DELETE /v1/vaults/{id}/credentials/{id}
```

The owner's policy stopped whole vaults from being created, archived or deleted, while creating, updating, archiving and deleting single credentials stayed possible. Blocking every write route under `/v1/vaults` requires denying four actions: `CreateVault`, `UpdateVault`, `ArchiveVault` and `DeleteVault`.